Global `claude` flags placed before `remote-control` are not carried over to the sessions that a Claude Code Remote Control server creates. Remote Control is the feature for using local sessions from another device, and `claude remote-control` runs its server. The rule also covers a flag that a wrapper script adds. Some flags, such as `--verbose` or `--model`, still let the server start, but with any other flag the server doesn't start.

```bash
# Starts, but its sessions don't inherit --model
claude --model <model> remote-control
```